# Review of a managed settings change that freezes plugin versions

A colleague who administers Claude Desktop on third-party (3P) 20.24353.0 proposed these Claude Code managed settings for every device and for one Linux SSH host. The goal is to keep Claude Code from updating plugins in Code sessions.

```json
{
  "env": {
    "DISABLE_AUTOUPDATER": "1"
  }
}
```

**On devices, it works, with wider reach.** The variable stops plugin updates in local Code sessions and avoids the side effects of the Claude Desktop keys. For users who also run Claude Code in a terminal, it halts Claude Code's own updates and plugin updates there too. A user who sets `FORCE_AUTOUPDATE_PLUGINS` overrides it.

**Watch the policy.** New managed settings can replace Claude Desktop's policy, including the sandbox, so follow the procedure for adding a key to Claude Code managed settings.

**Check the console.** If the organization uses the Enterprise Admin Console and lets developers sign in from Claude Code, these settings cause Claude Code in the terminal and in VS Code to ignore the console settings on the device. Then choose `disableAutoUpdates`, `disableNonessentialTelemetry` or `userPluginMarketplacesEnabled`, or follow the procedure for keeping managed settings beside the console.

**On the SSH host, a line may be missing.** Placing the variable in the host's own managed settings is correct. If the host has never had managed settings, add `"parentSettingsBehavior": "merge"`, or they will replace the policy that Claude Desktop supplies.

**A narrower fix may do.** In 20.24353.0 or later, a marketplace added in Claude Code's managed settings auto-updates by default unless its `ref` is a full commit SHA. If one such marketplace is the only concern, pin it or add `"autoUpdate": false` to its entry.